Linked billing, which lets a customer's Claude organization pay for the usage of a developer's app at the organization's own rates, is available in beta on the Claude API. Its beta header value is:

```
user-profiles-billing-2026-10-01
```

The header is not required on every call that an app makes. It is needed only by requests that send `billing_policy`. Because the feature is in beta, its endpoints, parameters, and behavior can change.